# Worked Example: Pull Request Review With the Claude Code Base Action

The README of `anthropics/claude-code-base-action`, the GitHub Action that runs Claude Code in a workflow, includes a pull request review example. Its first part reads:

```yaml
name: Claude Code Review

on:
  pull_request:
    types: [opened, synchronize]

jobs:
  code-review:
    runs-on: ubuntu-latest
    steps:
      - name: Checkout code
        uses: actions/checkout@v6
        with:
          fetch-depth: 0

      - name: Run Code Review with Claude
        id: code-review
        uses: anthropics/claude-code-base-action@beta
        with:
          prompt: "Review the PR changes. Focus on code quality, potential bugs, and performance issues. Suggest improvements where appropriate. Write your review as markdown text."
          claude_args: '--allowedTools "Bash(git diff --name-only HEAD~1),Bash(git diff HEAD~1),Read,Glob,Grep,Write"'
          anthropic_api_key: ${{ secrets.ANTHROPIC_API_KEY }}
```

The workflow fires on `pull_request` events of type `opened` or `synchronize` and runs on `ubuntu-latest`. After `actions/checkout@v6` fetches the code with `fetch-depth: 0`, the step with `id: code-review` asks for a markdown review of code quality, potential bugs and performance issues. Its tool list names two specific git commands, `git diff --name-only HEAD~1` and `git diff HEAD~1`, plus the file tools `Read`, `Glob`, `Grep` and `Write`.

A third step publishes the result, and it begins:

```yaml
      - name: Extract and Comment PR Review
        if: steps.code-review.outputs.conclusion == 'success'
        uses: actions/github-script@v7
        with:
          github-token: ${{ secrets.GITHUB_TOKEN }}
```

Because of the `if` line, this step runs only after a successful review. Its script parses the JSON execution log at `steps.code-review.outputs.execution_file` and walks through it from the end. The preferred text comes from the last event that has `type === 'result'` and a string `result` field. When no result event was written, the script joins the `text` blocks in `message.content` of the last `assistant` event that has text. It then posts the review as a PR comment through `github.rest.issues.createComment`.

For workflows that process untrusted input such as fork pull requests, the README says to use `anthropics/claude-code-action` instead.